**Column reference: five cells per lever in a Claude API latency search**

At the end of a measured latency search, where many speed-up changes to a Claude API workload are weighed against each other on an eval, the report accounts for "what was tried" with a single table, the options table. A lever is any change that might make the workload faster, such as caching, a different model, or an effort setting. Each lever that was considered gets its own row, whether or not it ever ran.

```
Option | What it moves | Status | Result: seconds, quality, cost | Note
```

**Option** names the lever.

**What it moves** says what the lever acts on.

**Status** takes one of exactly four values: kept, dropped, can't tell, not tried. The last value is what lets an untested lever appear in the table, and it always has a reason attached.

**Result: seconds, quality, cost** opens with a ratio. A pass runs a set of configurations (combinations of model, effort and thinking) interleaved over the same tasks, and the baseline, meaning the current setup, is always one of them. The ratio compares the lever with the baseline from that very pass, not with a baseline number from another pass. The interval is written with the ratio, and quality and cost per task come after it.

**Note** has two jobs. It identifies the route by which the lever was measured. For a lever that is a trade, it also states what is given up in exchange.